An astronomy club's developer hands overnight coding jobs to an agent that runs while she is out observing, so nobody is around to answer questions. Her last request was "speed up the image stacker," and the morning after took several rounds of corrections.

When a coding product on Claude Sonnet 5 limits required user interactions, the first human turn should carry the task, the intent, and the relevant constraints. A well-specified, clear, and accurate description upfront can help maximize autonomy and intelligence while minimizing the extra tokens used after user turns. Her request could read:

```text
Task: make the image-stacking step process frames in parallel.
Intent: a full night's frames should finish before breakfast on a laptop.
Constraints: keep the output format unchanged and add no new dependencies.
```

Each line covers one of the three items, so Claude Sonnet 5 receives the goal and its limits before the work begins, and she has less to explain afterward.